**Troubleshooting a stalled hill-climb on a Claude app eval**

Hill-climbing means improving a Claude-powered app against a fixed eval: run the eval, read the failures, change one thing, run again. Each round, an analyzer reads transcripts and picks what to fix in the artifact, which is whatever content you are tuning. Two stalls can hide from that per-round analyzer. Both surface once you sort the remaining failures into buckets by root cause.

*Symptom: many small buckets remain, and none ever gets a turn.*

The analyzer is asked for the "single behavior that most often costs the grade." That instruction sends it to the worst bucket first, every round, so a long tail of buckets that each lose one or two cases is never reached. Look at your categorization. If about a dozen dimensions each account for two or fewer failures, and the artifact has no coverage for any of them, run a breadth pass: draft minimal coverage for all the uncovered dimensions in parallel and apply it in one go.

*Symptom: one feature stays flat whatever you add.*

This can be mid-run grader drift. The eval was shown to be trustworthy before the loop began, yet a rubric may be subtly wrong for a single feature, or a canonical answer may have gone stale. You will not see an implausible jump in the score. The sign is a feature that refuses to move. When a bucket has resisted three rounds of content that looks correct to you, re-read its rubric before you write a fourth round.

| What you see | Likely cause | Next move |
|---|---|---|
| A dozen tiny, uncovered buckets | Worst-bucket-first selection | Breadth pass |
| One bucket unmoved after three rounds | Grader drift | Re-read the rubric |